Who will actually be asking Claude about truck availability? At a moving company, that question decides the setup. The fleet calendar sits behind a private Model Context Protocol (MCP) server, and the developer has two requests on her desk. Marketing wants a booking assistant on the website. The office coordinators want to check trucks while chatting in claude.ai.

Both requests call for an MCP tunnel, a path from Claude to a private MCP server, but each belongs to a different product. The website assistant is an app built with the Messages API or Managed Agents, so it falls under the Claude Platform version of MCP tunnels, which is in research preview. The coordinators are organization members working in claude.ai, so they fall under the Claude Enterprise version. To serve both groups, the company gets access and sets up a tunnel in each product.